Compliance API scopes on a new Enterprise Admin API key, for example `read:compliance_org_data` or `delete:compliance_user_data`, cover all linked organizations under one condition: the key is created at admin.claude.com. Linked organizations are the Claude Enterprise organizations that share a parent organization. A new key created in any other place does not get that reach. These scopes also work only while the Compliance API is on.